**For a fair A/B I sent byte-identical requests, apart from the model name, to Claude Opus 5.5 and Claude Fable 5.2. A reviewer says the comparison is skewed. How?**

Check whether those requests set `effort`, the parameter that controls how deeply the model thinks. When it's omitted, each model uses its own default: `medium` on Claude Opus 5.5 and `high` on Claude Fable 5.2. Your Claude Fable 5.2 arm therefore ran one level higher. No error flags this. The request succeeds, and the only signs are different cost, latency and results. Set `effort` explicitly, then re-run your effort sweep, meaning your own evals at the different effort levels, to choose the setting for Claude Fable 5.2.